A wall display in a robotics lab is meant to show a progress bar per researcher: Claude spend so far against that person's cap. The first prototype tried to compute caps by merging a list of teams, seat types and one-off exceptions, and it drifted out of date.

Since the lab is a Claude Enterprise organization, the Spend Limits API already does the resolving. `GET /v1/organizations/spend_limits/effective` returns every current member with three things: the resolved effective spend limit, the level it was resolved from (`source`), and the period-to-date spend. The bar needs the first and third, and a caption can use the second.

The call takes an Enterprise Admin API key with the `read:spend_limits` scope. Period-to-date spend is informational and might read `"0"` when the reading is temporarily unavailable, so an empty bar is not proof of zero use.